**Q: Where does Claude get a listed company's historical numbers when running initiating-coverage?**

From the company's latest 10-K, its annual report. For a public company, Step 1 of Task 2 (Financial Modeling) in Anthropic's initiating-coverage skill tells Claude to go to SEC EDGAR, search by company name or ticker, and download that filing. Claude is then directed to Item 8, Financial Statements and Supplementary Data. The step is conditional: if the historical financials have already been extracted, for example because the user supplied them in a file, Step 1 is skipped and work moves on to Step 2. The skill is part of the equity-research plugin in the anthropics/financial-services repository.